The CLAUDE.md Management plugin states its purpose in its Claude marketplace listing: "Keep your project memory fresh and effective." According to the listing, the plugin's tools for auditing CLAUDE.md files and capturing session learnings exist so that Claude has the context it needs to work efficiently in a codebase.